A sales analyst installs his company's Claude plugin on claude.ai, asks Claude to pull account records, and gets nothing back. A colleague using the same plugin in Claude Code never had to add anything on a plugin page.

The plugin reaches the company's tools through a remote MCP server, a server at a URL that gives Claude a product's tools, listed in the plugin's `.mcp.json` file. The apps treat that entry differently. Claude Code connects to the server directly. In claude.ai chat and in Cowork, the server shows up under **Connectors** on the plugin's page and works only after the person adds or connects it there.

The analyst should open the plugin's page, find the server under **Connectors**, add or connect it, and sign in through the server's OAuth flow. On Team and Enterprise plans, an Owner first adds the connector for the organization.